**How can I tell when a Claude Sonnet 5.5 thinking block got discarded because it came through the wrong account? My responses show nothing.**

You see nothing because the drop is silent without the preserved thinking beta header. A Claude Sonnet 5.5 `thinking` block sent by an account other than the one that produced it, or one linked to it, is removed while the request succeeds. With the beta header on, the Claude API and Google Cloud Vertex AI report each such block like this:

```
{"type": "thinking_dropped", "reason": "organization_binding_mismatch", "path": ...}
```

Check for the reason `organization_binding_mismatch` specifically. It distinguishes the account case from `model_binding_mismatch`, which means the current model cannot read the block.